# Worked Example: Ranking Products by NPS with create-viz

The create-viz skill of the Data Analyst plugin, from Anthropic's knowledge-work-plugins repository, is invoked as `/create-viz <data source> [chart type] [additional instructions]`. Consider this request:

```
/create-viz Here's our NPS data by product: [pastes data]. Create a horizontal bar chart ranking products by score.
```

The skill's workflow has six steps: understand the request, get the data, select a chart type, generate the visualization, apply design best practices, and save and present.

**Understanding.** The skill asks Claude to determine the data source, chart type, purpose and audience. Here the source is pasted data and the chart type is given.

**Getting data.** Pasted or uploaded data is parsed into a pandas DataFrame, the library's table object, and cleaned as needed through type conversions and null handling. Had the data needed querying with a warehouse connected, the skill would direct Claude to write and execute the query instead; data from earlier in the conversation would be reused.

**Selecting the chart.** The user named the type. Without one, the skill tells Claude to recommend a chart from the data and the question and explain briefly. Its guide pairs a ranking with a horizontal bar chart, a category comparison with a bar chart (horizontal if there are many categories), and a trend over time with a line chart.

**Generating and designing.** After the Python code is written, the design rules call for sorting products by score rather than alphabetically, unless there is a natural order. The title should state the insight, as "Revenue grew 23% YoY" does and "Revenue by Month" does not. Labels should avoid 90-degree rotation where possible, and a legend should not cover data.

**Saving and presenting** closes the workflow.